**Our company is changing identity vendors next quarter. A colleague told me that Anthropic only documents first-time SSO setup for Claude and has nothing on moving providers. Is that true?**

Your colleague is mistaken. The Claude Help Center has a dedicated article for this case, "Switch to a different Identity Provider (IdP)". It is part of the collection "Identity management (SSO, JIT, SCIM)" and is distinct from "Set up single sign-on (SSO)", the article on SSO setup. When planning the move, start with the article on switching. The same collection includes the sub-collection "Setup by identity provider", with 5 articles of provider-specific guidance, which is worth checking for the provider that you are moving to.